The Economist - Graphs plugin for Claude retrieves and visualises data from The Economist's Trump tracker, and its listing in the Claude marketplace says that answers can be broken down by demographic group. Four breakdowns are named: age, education, race and sex. The answers concern the president's popularity at national and state level and on various issues.